A support team lead wants Claude to read incoming customer tickets through a server that her helpdesk vendor hosts. A colleague asks what happens if someone hides instructions for Claude inside a ticket.

His question is about prompt injection, where text planted in content tries to steer the model. The vendor's server would be added by URL as a custom connector, a link from Claude to a remote MCP (Model Context Protocol) server, and these connectors carry prompt injection risks. Claude has built-in protections, but users should still be aware of the risk before they connect.

The risk matters because a remote server's tools can change or delete data and take actions for the user. She should connect only to a server from a trusted organization, monitor Claude's actions for unintended effects, and review tool approval requests carefully.